**`option.WithHeaderDel("Authorization")` in the Go SDK**

`option.WithHeaderDel("Authorization")` keeps a key found in `ANTHROPIC_API_KEY` off the request when you set `X-Api-Key` yourself. Use the pair with the Anthropic Go SDK for Claude API version `2026-10-21` when a proxy or gateway reads the older header:

```go
client := anthropic.NewClient(
	option.WithHeader("X-Api-Key", apiKey),
	option.WithHeaderDel("Authorization"),
)
```

`environments.WorkPoller` and `environments.EnvironmentWorker` do not pass along the hand-set `X-Api-Key`, as they are given their own key.